Short on time before a deadline, a chief financial officer asks whether the control-testing paperwork that her team drafted with AI help can go into the audit file without anyone else reading it. The audit-support skill in Anthropic's finance plugin answers this at the top of its instructions. It assists with SOX compliance workflows but does not provide audit or legal advice, and it says that all testing workpapers and assessments should be reviewed by qualified financial professionals. The skill also notes that "significance" and "materiality" are context-specific concepts that are ultimately assessed by auditors. Its stated purpose is to assist professionals in creating and evaluating effective internal controls and documentation for audits. The drafts therefore go to a qualified financial professional for review, and the final judgment on what is material rests with the auditors.